**`GET /v1/organizations/external_storage`**

`GET /v1/organizations/external_storage` is the Admin API request that lists your External Storage, meaning Anthropic's records of the buckets registered for customer-owned storage in Enterprise Frontier Safeguards (beta). It helps when a registration is refused as a duplicate: Anthropic does not accept a second registration of the same bucket, and the list lets you find the one that already exists.